An account manager receives a customer email with several PDF drawings attached. He is about to save the drawings to the quoting folder and drop the message itself, which looks like a polite "can you do this?" The customer-inquiry-intake skill in Anthropic's Claude for Manufacturing plugin gives him a reason to keep it.

A PDF drawing package with an email is one of the five arrival formats the skill lists for a request for quotation (RFQ). In this format, the skill says, the commercial terms are often in the email while the technical content is in the attachments. Its rule reads: "The email body is an input, not a covering note." Claude therefore treats the message text as material to extract from, alongside the drawings, and the manager should pass along both.